**If we delete a Claude Tag session by mistake, can we undo it? And what happens to a task it's in the middle of?**

There is no undo: once an Enterprise organization deletes a Claude Tag session, it can't be restored. Anthropic's December 4, 2026 announcement of session deletion lists three consequences. Any work still running in the session stops. Output that hasn't been saved yet is lost. The session itself is gone for good, along with its transcript. A task that is partway through will therefore not finish, so save anything you want from the session, and let running work complete if you need its result, before you delete it.